# Worked example: importing local sessions only in Claude Desktop on 3P

Priya's team has moved to Claude Desktop on third-party (3P), which uses the organization's own inference provider. Her administrator has set `claudeAiImport` with `enabled` set to `true` and has not set `allowedOrganizationUuids`, so local import is available. Priya wants the tasks and Code sessions from the earlier Claude Desktop install on her laptop, and she has no claude.ai chats worth bringing.

She opens **Settings > Import & export** and clicks **Import…**. On step 1, which handles claude.ai chats and projects, she clicks **Skip this step** and not **Continue**, because local sessions are all she is after.

In step 2, the wizard scans her laptop for tasks and Code sessions from the earlier install and lists what it finds. She chooses how far back to include.

Priya also has a copy of the application-data directory from her old desktop computer, and she considers adding it as another folder. An added folder yields only sessions, their output files, and project names. Because she copied nothing but the application-data directory, the old desktop's Code sessions would not be imported at all. She also wants that machine's attached files, memory, and project files. The way to move those, along with the Code sessions, is to export her data on the old desktop, so she leaves the folder out and plans that export separately.

Step 3, **Review**, summarizes what will be added. Priya checks that it shows the laptop's sessions and clicks **Import**, which copies them into her local session store.